Humans working alongside AI will do better than even the very best AI tools on their own, and better than humans who have no AI. That prediction is a strongly held belief at one legal technology company that uses Claude, whose chief executive also expects AI, which he sees becoming fundamental to legal work, to reshape the way law firms and in-house teams operate. Anthropic's customer story attributes both statements to Legora CEO Max Junestrand.